Hana freelances for a fitness studio that has apps on phones, tablets, laptops, headsets and watches. The owner asks her whether a Claude feature could reach all of them through Apple's model tools, and which system versions it would run on.

Anthropic's Swift package for calling Claude from Apple's Foundation Models framework works on five operating systems: iOS 27, iPadOS 27, macOS 27, visionOS 27, and watchOS 27. The package was announced on June 9, 2026, and it is in beta.

Hana can tell the owner that each of the studio's five device types has a matching system on that list, and that the version named in every case is 27. Her estimate should also state the beta status, so the owner knows the stage the package is at before approving the work.